**Q: Our runners exit properly now, but finished Kubernetes Jobs and old VMs are piling up. Isn't Claude Code supposed to clear those?**

Removing them is something you arrange on your platform. In a Claude Code self-hosted environment (public beta, Team and Enterprise plans), your `spawn-runner` hook submits a workload for each on-demand runner, and that workload should be removed when the runner exits. On Kubernetes, one way is to set `ttlSecondsAfterFinished` on the Job. For a virtual machine, you can have its start script delete the VM afterwards. Leftovers can also block re-opened sessions if the hook names workloads by session ID rather than by `CLAUDE_RUNNER_ORDER_ID`.